**Update Bundle Repositories and access that a read does not show**

Update Bundle Repositories, part of the beta Claude Tag API, replaces a Bundle's lists of GitHub repositories but does not disturb access that a read of those repositories omits, such as access to a personal account's repositories.

```
POST /v1/organizations/claude_tag/bundles/{bundle_id}/repositories
```

There is one exception. Adding the entry `owner/*` removes access to a repository that Claude's GitHub App no longer reaches in that GitHub organization.